**Edited the tunnel routes. `docker compose down` and back up?**

A restart of one service is the step you need. In the MCP tunnels quickstart for Claude Platform (research preview), the Compose stack has a proxy service named `mcp-proxy` whose configuration comes from `config/mcp-proxy.yaml`, the file that maps route names to MCP servers. Once you have saved a new route there, restart that service:

```bash
docker compose restart mcp-proxy
```

The proxy logs `route configured` when it loads a route, so `docker compose logs mcp-proxy | grep "route configured"` is a handy follow-up check. The server that the route points to must also be defined in `docker-compose.yaml` or running on the same Docker network.